Replaying the history of setting changes from the Claude Compliance API Activity Feed may not reproduce how an organization is configured today. The feed logs saved edits, through types like `claude_organization_settings_updated`, and stays silent when Anthropic alters a setting's default. A value rebuilt from activities can therefore miss a default change. The current value is returned by the endpoint named Get effective organization settings.